A freelance web developer keeps six client projects side by side in one parent folder. She wants Claude Code to edit only the project she opened, even in a permission mode where edits go through with little review, and so far she has been watching every file path by eye.

Claude Code 2.1.314, released October 30, 2026, added a setting for this: `permissions.blockWritesOutsideWorkingDirectories`. With it, the Write, Edit and NotebookEdit tools refuse any path that lies outside the session's working directories. The refusal holds in every permission mode, so switching modes does not reopen the neighboring folders to those three tools.

She first runs `claude --version` to confirm that she is on 2.1.314 or later, then turns on `permissions.blockWritesOutsideWorkingDirectories` in her Claude Code settings. The release described the block for Write, Edit and NotebookEdit specifically, so those are the tools she counts on it to cover.